A JSON Schema feature that is off limits when asking Claude for JSON outputs is equally off limits in a tool marked `strict: true`. These two uses share their limitations and their grammar pipeline, and the shared rules are the schema rules of Claude structured outputs. The accepted language is standard JSON Schema with certain features restricted. Model generation matters as well: on Claude 5.5 and earlier models, some rules and limits are different from those on later models.